Resumable Messages is a Claude Platform beta feature, launched on December 22, 2026, that uses the `resumption-2026-10-08` beta header. It lets an interrupted response continue. A response that stops at `max_tokens`, at the server timeout, or with `pause_turn` can return a resumption token. The client can then send the complete blocks back together with that token, and Claude picks up at the point where it stopped.